**I generate my Claude Code marketplace.json from a script, and now validate complains about "control or bidirectional-formatting characters" and an empty author. I can't see anything odd in the file!**

Those characters can be hard to spot. `claude plugin validate` raises an Error when the marketplace `name` holds a control character, such as an escape or a newline, or a Unicode bidirectional-formatting character. The text is `Marketplace name cannot contain control or bidirectional-formatting characters`. Plugin entries get the same check on `plugins[i].name`, with a message that begins `Plugin name` instead. Check whether your script leaves a newline in either value.

The second message, `Author name cannot be empty`, says "author" but points at `owner.name` in `marketplace.json`. It is also an Error, and filling in the owner's name clears it.